Airfield Directory, the Claude marketplace plugin that gives general aviation pilots airfield reports, fees and aviation data, states its access terms in a single line at the end of its description: "Free, public, no account needed." By the listing's account, then, using the plugin costs nothing, it is open to the public, and it does not require an account.